Prices change, and an eval case written when a product cost $20 will fail a Claude API application that correctly reports the current $25. The error lies in the answer key. Dates, API responses and library versions can expire in the same way, so any reference answer resting on such live facts needs a known date of last verification. Claude Platform's eval health checklist covers this with a task design check called staleness.